A downgrade, in preserved-thinking terms, is a model switch in which the new model cannot read the existing thinking blocks. Two kinds of move involving Claude Haiku 5.5 qualify. The first goes onto Claude Haiku 5.5 from an Opus 5-series model, Claude Sonnet 5.5, or a Claude Fable or Claude Mythos model. The second goes from Claude Haiku 5.5 to a model that doesn't read its blocks. The Claude API drops the unreadable blocks with reason `model_binding_mismatch` and returns 200, whether `prefix_mismatch_behavior` is `"error"` or `"drop_block"`.